The linking flow in linked billing (beta) starts when a customer clicks the platform's button, such as "Link your Claude organization." The customer signs in to Claude and picks an organization if their email belongs to more than one. Someone without a Claude account or Claude Console organization can create them, add credits, and come back. After reading how billing works, the customer sets a monthly spend limit or continues without one; an app in testing requires $50 or less. An approval page shows the app's name and request and says usage is billed under the organization's existing billing terms. Approving returns the customer to the app.